A Sprite, as defined by the Sprites plugin listing in the Claude marketplace, is "a hardware-isolated execution environment for arbitrary code: a persistent Linux computer". The definition names four properties: the isolation is described as hardware isolation, the code that runs inside can be arbitrary, the computer is persistent, and its operating system is Linux. Claude can manage these environments through the plugin's MCP server.